A string such as `invite_015gWxCN9Hfg2QhZwTK7Mdeu`, beginning with `invite_`, is how an organization invite's ID looks in the Claude API reference. It appears as the `id` field in the sample response for `GET /v1/organizations/invites/{invite_id}`, the beta Get Invite endpoint. The same sample object labels itself with the value `"invite"`, which sits in its `type` field.